**An angry draft to a late payer**

After the third late payment in four invoices, Omar, who owns a small IT support firm, typed a reminder in capital letters and hinted at consequences. Before sending it, he asked himself how tough such an email ought to be.

Anthropic's Small Business plugin offers a reference point in its invoice-chase skill. The skill's firm reminder example deals with a made-up customer who has the same record, and it describes its tone as "Firm but professional — no threats, no caps". The sample greets the customer with "Hi Tom," states that Invoice #1038 for USD 450 is 47 days past due, and asks, "Please remit payment by May 2." It relies on plain facts and a deadline. To match it, Omar would remove the capital-letter emphasis and the threats and keep the amount, dates and payment link.